Reading channels and posting messages are the two Slack permissions a trivia-night host bot relies on. Its Go developer tried to list them as a slice while storing the details needed to renew the bot's token, and got stuck on the shape.

When a new MCP OAuth credential is added to a Claude Managed Agents vault, which holds credentials for MCP servers, the renewal details go in the `Refresh` field as `anthropic.BetaManagedAgentsMCPOAuthRefreshParams`. In the Go SDK, `Scope` is a single space-separated string wrapped in `anthropic.String`. The token URL, client ID and refresh token are plain strings in `TokenEndpoint`, `ClientID` and `RefreshToken`.

```go
refresh := anthropic.BetaManagedAgentsMCPOAuthRefreshParams{
    TokenEndpoint: "https://slack.com/api/oauth.v2.access",
    ClientID:      "1234567890.0987654321",
    Scope:         anthropic.String("channels:read chat:write"),
    RefreshToken:  "xoxe-1-...",
    // TokenEndpointAuth carries the client secret
}
```

This value is assigned to `Refresh` on `anthropic.BetaManagedAgentsMCPOAuthCreateParams`, which reaches `client.Beta.Vaults.Credentials.New` through `Auth`.